Three Opus models, three Sonnet models and one Haiku model can return a conversation summary on request when you use Claude in Microsoft Foundry hosted on Azure. The Opus versions are Claude Opus 5.5, 5 and 4.8, the Sonnet versions are Claude Sonnet 5.6, 5.5 and 5, and the Haiku version is Claude Haiku 5.5. These seven are the Azure-hosted models listed for on-demand compaction, a Messages API beta invoked with the `compaction` parameter.